**Q: A teammate toggles ultracode straight from the `/effort` slider in Claude Code. What key is that, and does my version matter?**

The key is Tab, and the version does matter. Tab runs `effortSlider:toggleUltracode`, which switches ultracode on or off for this session, and it does so only when the slider offers ultracode. The action requires Claude Code v2.1.284 or later.

The same v2.1.284 minimum covers the two actions that move the slider: `effortSlider:decreaseEffort` (Left by default) steps down to the next lower effort level, and `effortSlider:increaseEffort` (Right by default) steps up to the next higher one.

All three live in the `EffortSlider` keybinding context, which applies to the slider that `/effort` opens when you give it no arguments. Rebind them in an `EffortSlider` block of `~/.claude/keybindings.json`.